**A Claude button that doesn't match its specified design**

A Claude Platform OAuth (beta) sign-in or Linked billing button can end up looking different from its specified design even with the supplied CSS in place. One cause is a rule in the site's own style sheet, such as `.nav a`, that also matches the button and overrides its styles. The remedy is to rewrite that site rule so it excludes any element carrying the `claude-button` class.

```css
/* Can override the button */
.nav a { /* site styles */ }

/* Skips the button */
.nav a:not(.claude-button) { /* site styles */ }
```